After picking a couple of warnings to switch, a front-end developer wants proof of what happened: which ones are now on, which are off, and which were left as they were.

The hookify plugin's configure command ends by having Claude show a summary titled "Hookify Rules Updated". Once the rule files are edited, the rules are grouped under Enabled, Disabled and Unchanged:

```
## Hookify Rules Updated

**Enabled:**
- warn-console-log

**Disabled:**
- warn-dangerous-rm

**Unchanged:**
- require-tests

Changes apply immediately - no restart needed
```

In this example, the developer turned on the `console.log` warning, turned off the `rm -rf` warning, and left the test requirement alone. The closing line tells her that she can keep working without restarting anything.